A statistical test that doesn't suit the type of data, a sample size that fails to add up, a p-value that looks mathematically doubtful: these are faults a reader wants to know about before relying on a study. A user who uploads the manuscript and its data files to Claude.ai can add a line such as "Flag any problems you notice" to the verification prompt, list these faults as examples, and have Claude call them out.